**Does Claude Academy have anything for students on studying with AI without just outsourcing the homework?**

Yes. The Claude Academy course AI Fluency for Students includes a 45-minute lesson called "AI as a learning partner". It teaches four things. You learn to tell the difference between using AI to do work and using AI to learn. You apply the course's 4Ds (Delegation, Description, Discernment and Diligence) specifically to learning situations. You create an AI learning partner, a study buddy that enhances your learning instead of replacing it. You also build a living learning journal that tracks your growth over time. The lesson combines a video with exercises, and you can do the learning-partner setup with Claude or another AI assistant you prefer.